**Java backend, a PHP admin panel, and one Rust worker. How does each reach Claude API user profiles without losing restriction and ban data?**

Call the non-beta namespace in each Anthropic SDK:

- **Java:** `client.userProfiles()` in place of `client.beta().userProfiles()`
- **PHP:** `$client->userProfiles` in place of `$client->beta->userProfiles`
- **Rust:** `client.user_profiles()` in place of `client.beta().user_profiles()`

Some releases of the beta namespace add a user profiles beta to the `anthropic-beta` header without being asked. The `user-profiles-2026-09-04` beta and earlier ones omit `enforcement_status` and `enforcement_actions`, the fields that report restrictions and bans, and they make the `enforcement_status[]` list filter return a `400`. If your code sets such a beta itself, remove it and keep the others.